**I assumed Anthropic signs Access Transparency checkpoints on a fixed nightly schedule. Must inclusion checks wait until the next day?**

There is no need to wait overnight. In the transparency log (beta), a new checkpoint, the signed statement of the log's size and root hash, is published whenever your organization's log grows.

An inclusion proof shows that one event sits at its position in the log, and it becomes available once a published checkpoint covers that position. Normally this happens very shortly after the event appears on the Activity Feed. Calling the Compliance API's `GET /v1/compliance/transparency_log/inclusion` sooner returns `404`. Handle that case by pausing for a short delay and then retrying the request.